**Where is the setting for which browser Claude uses?**

*I want Claude to stop using Chrome and use its own browser by default. I can't find the switch.*

The option is called **Preferred browser**. To reach it:

1. Open **Settings > Capabilities** and look for **Where Claude works**. If that section isn't there, open **Settings > General** and look for **Tasks**.
2. Under **Preferred browser**, pick **Built-in browser** or **Chrome (Claude in Chrome)**.

For your case, choose **Built-in browser**, the one that comes with Claude Desktop. If you're on the legacy layout, where the message box shows **Chat** and **Cowork**, you'll find **Preferred browser** in **Settings > Cowork** instead. You can change this default at any time.